A deployment template at an online bookstore left a variable blank, so the signing secret of its Claude prompt-approval service came out as just `whsec_`. The developer noticed that the Python code would happily compute signatures with nothing as the key.

For an AI security server behind Inference hooks (Claude Enterprise organizations only), a broken secret should lead to rejection. An empty key is dangerous because anyone could forge a signature with it. A secret that isn't valid base64 makes `b64decode` with `validate=True` raise `ValueError`, which the verifier catches so that it refuses the request rather than crashing:

```python
try:
    key = base64.b64decode(secret.removeprefix("whsec_"), validate=True)
except ValueError:
    return False  # misconfigured secret
if not key:
    return False  # empty key
```

Both checks belong before the HMAC is computed from `key`.